**Q: COPPA 2025 amendments: deadline and main changes, per Anthropic's product-legal plugin?**

The Product Legal Currency Watch, a reference file in the product-legal plugin of Anthropic's claude-for-legal repository, gives April 22, 2026 as the compliance deadline for the COPPA 2025 amendments and files them under children's online safety. It records four changes. Biometric identifiers and government IDs now count as "personal information". Third-party disclosure tied to targeted advertising requires separate consent. An information security program is mandatory. Indefinite retention is prohibited. That entry reflects the file's verification on 2026-05-10, and the file asks readers to verify each entry once the last-verified date is more than 90 days old.